**Q: My supplier just wrote back that they can only ship part of my order. What should I expect the inventory-planner skill to do with that news?**

It calls for redoing the math on the real shipment. When a vendor responds with a partial shipment or a substitution, the inventory-planner skill in Anthropic's Small Business plugin tells Claude to recompute days of cover, meaning how long stock will last, using what is actually coming rather than what was ordered. Claude is then to report two things to you: the gap, and whether that gap changes the stockout date, the day the item runs out. If the vendor's reply involves a substitute part, the skill leaves the decision to accept it with you.